To save money, a bookkeeping assistant on the Claude API lowers its effort level for easy questions, turns thinking up for hard ones, and sometimes changes its tool selection setting between turns. The developer also enabled prompt caching, which reuses earlier parts of a request, but every request is a cache miss.

In tool use with prompt caching, constant misses most likely come from `tool_choice`, the thinking configuration, or `output_config.effort` varying between requests. For `tool_choice`, there are two options: keep it stable, or place the `cache_control` breakpoint (the cache marker) before the point of variation. For the other two settings, hold the thinking configuration and the effort level constant for the life of a cached conversation. The bookkeeping app should choose its thinking and effort settings when a conversation starts and keep them until it ends.